Two Claude API endpoints, `/v1/messages` and `/v1/chat/completions`, accept requests that a product can charge to its customer's Claude Platform organization. Message Batches can't be charged to the customer this way, and neither can billable code execution. Some other things are also unsupported during the beta. Direct payment to Anthropic is required of both organizations, the customer's and the product's. These limits belong to linked billing, which Anthropic made available in beta on November 17, 2026.